**Where Claude Tag's BigQuery queries appear to come from**

From the viewpoint of a VPC Service Controls perimeter, BigQuery queries sent by Claude Tag originate inside Google Cloud, in a project owned by Anthropic. Admitting that project by number is the wrong move, since Anthropic can change it without notice; the working approach is an ingress rule keyed to the service account created for Claude. The same origin explains why one tempting fix leaves queries failing: putting Anthropic's published egress IP range on an access level's allowlist.